# How to get started with the Claude Enterprise deployment course

"Deploying Claude Enterprise with Confidence" is a Claude Academy course that builds a rollout plan lesson by lesson. These steps prepare an admin to work through it.

1. **Confirm your seat.** The course addresses the admin who leads or assists the rollout, specifically the Owner. The five rollout decisions (Structure & Identity, Access, Governance, Spend, Visibility) are organization-wide settings that take Owner-level access.

2. **Download the work-along companion.** This is the rollout plan you fill in as you go, offered as an editable Word file or a fillable PDF. It has one section per lesson, grouped under the five decisions.

3. **Write the objective before opening any settings.** State what success looks like, then state any constraints particular to your company or its teams. You will hold each of the five decisions against it.

4. **Learn the three-step frame.** Lessons 4 to 11, which set configuration decisions, use the same headings in the same order. "Your decision" states what is being decided. "The choices you can make" lays out the options and what points toward one over another. "If you change this later" covers what to consider, for you and for your members, before reversing it.

5. **Record something after every lesson.** Enter either your decision or the context you will take to that decision's owner.

6. **Know where mechanics live.** The course teaches judgment, and step-by-step setup is in help center articles. For questions about your own setup, ask the account advisor, an AI assistant in organization settings, if your organization has it.